One element in a youth soccer coach's roster app looks wrong. Claude built the app as an artifact, an interactive app made in the conversation, and nearly all of it is right. The coach doesn't know what the element is called, and "the small thing under the other thing on the left" is the best description he can manage.

He can point at it. He takes a screenshot of the artifact, circles the specific part that needs work and uploads the marked image to Claude with a brief instruction such as "This part. Fix this." The circle identifies the element, so he has no need for design terminology or a long account of where it sits on the screen.